Retry logic in a résumé-review service watches only for HTTP 429. Under heavy load the reviews seemed to lose their expert input, yet the retry counter stayed at zero.

The service has `claude-sonnet-5` as executor, consulting `claude-opus-5-6` through the advisor tool (beta on Claude's Messages API, header `advisor-tool-2026-03-01`). Rate limits surface in two places. When the executor is rate-limited, the entire request fails with HTTP 429. When the advisor is rate-limited, the request succeeds and the `advisor_tool_result` block carries the error:

```json
{
  "type": "advisor_tool_result_error",
  "error_code": "too_many_requests"
}
```

Advisor calls have no separate allowance. They use the same per-model bucket as direct calls to the advisor model, so any request the service sends straight to `claude-opus-5-6` competes with its advisor calls. The developer needs two checks: the status code for the executor, and the result blocks for the advisor.